# FAQ: what does the auto mode classifier go by, and what does it review?

These answers cover Claude Code's auto mode, in which a classifier blocks tool calls that it judges irreversible, destructive, or aimed outside your environment.

**Where can I read the built-in rules?**
Run `claude auto-mode defaults` in your shell. The output contains the `environment`, `allow`, `soft_deny`, and `hard_deny` rules built into Claude Code.

**The output is long. Can I pull out a single rule?**
Yes, and `jq` isn't needed. Give `--label` the start of the rule's label:

```bash
claude auto-mode defaults --label 'Git Destructive'
```

Labels are compared by prefix without regard to case, so `'git destructive'` finds the same rule.

**Why do some sections come back empty when I use `--label`?**
Any section in which no label starts with your text is printed as an empty list.

**Is that output always the exact rule set in use?**
Not necessarily. Check `/status` while in auto mode. If `Auto mode server` reads `Enabled`, the server has built-in rules that can differ from the printed ones, and no `claude auto-mode` subcommand will show them.

**I set `autoMode.classifyAllShell` to `true`. What does the classifier review in Code Mode?**
That setting suspends Bash and PowerShell allow rules while auto mode is active, and in plan mode while the classifier reviews commands. In a Code Mode session, however, the thing under review is the code that runs the commands, even when the setting is on. The classifier applies `hard_deny` and `soft_deny` to each piece of code as a whole before it runs, and a `permissions.deny` rule is the way to block a specific tool call that the code makes.